Whether a Zoom app is new or already exists determines which kind of OAuth scope it is meant to use. A newly built app gets the fine-grained kind, which supports marking a scope as optional; these are called granular scopes. A previously created app uses the legacy kind, known as classic scopes. This split between existing and new apps is how the Zoom plugin's zoom-oauth skill, in the anthropics/knowledge-work-plugins repository, presents the two scope types.